A frontend lead planning to move hundreds of old screens to a modern framework asks whether her team must wait until the server side is finished. In one LG CNS project, the two sides did not wait for each other. When LG CNS used Claude Code to migrate a Korean construction company's 20-year-old project management system, backend and frontend conversion ran simultaneously on 24/7 parallel tracks. On the backend, 2,888 of 2,913 APIs were converted, a 99.1% API mapping completion rate. On the frontend, 1,340 screens moved to React from MiPlatform, a proprietary legacy frontend platform that has reached end of service. Those screens were spread across a main portal and a partner portal.